# Handoff memo: upgrading our coding agent's model

To whoever takes over the upgrade of our coding agent, which is built on the Claude Messages API:

We use the `claude-api` skill, an open-source Agent Skill that carries Claude API reference material and a model migration subcommand. If your environment supports Agent Skills and doesn't have this one, install it from its home in the Anthropic skills repository (github.com/anthropics/skills):

```bash
npx skills add https://github.com/anthropics/skills --skill claude-api
```

The subcommand to run is `/claude-api migrate`, followed by the scope and the target model. As the edits go in, the skill describes each change and its reason, so read that output alongside the diff.

Expect a recommendation for `output_config.effort`, offered as a place to start on the target model. Ours is a coding and agentic workload, and for that use the skill points to `xhigh` on Claude Opus 4.8 and Claude Opus 4.7. The example recommendation for Claude Opus 5 is `high`, that model's default, so confirm the target before copying a value.

Expect flagged prompts as well. The migration marks any length-control, tool-triggering, subagent or instruction-following prompt that might act differently on the new model. Review the ones it finds in our agent.

The last thing the skill produces is a checklist of work left to us. Typically that means running integration tests, rechecking the prompts that control length, and establishing new cost and rate limit baselines.